**Announcing an optional add-on between an MCP client and server**

Priya maintains a Model Context Protocol (MCP) server for a render farm. Some jobs run for a long time, and she wants to use an add-on that not every client understands. So far she has been guessing support from the client's name.

The 2026-07-28 revision of the MCP specification added a place for this: an `extensions` field on both `ClientCapabilities` and `ServerCapabilities`, the structures in which each side states what it supports. The field supports optional extensions that go beyond the core protocol.

Her case matches the official tasks extension, `io.modelcontextprotocol/tasks`, which lets a server decide when to return a task handle to a client that declares the extension in the request's capabilities. In this revision, client capabilities arrive on every request in `_meta` under `io.modelcontextprotocol/clientCapabilities`, so she checks that declaration instead of the client's name.